**A `user_profile_id` I saw last month is now `null` on the same Safety Case. Did we corrupt something?**

Probably not; check the message's age. Each entry in a Safety Case's `transcripts` array identifies a flagged message by `item_id` and includes `user_profile_id`:

```json
{
  "item_id": "msg_01XFDUDYJgAACzvnptvVoYEL",
  "user_profile_id": null
}
```

Claude Platform's Safety Cases API (beta) returns `null` in two situations: the message has no user profile ID, or the message is more than 28 days old. A `null` alone can't tell you which applies. Safety Case files, which Anthropic can write to a bucket in your own cloud account, differ: when there's no ID, they leave the key out.